# Worked example: a Claude apps gateway on EKS that calls Amazon Bedrock

A platform team runs the Claude apps gateway on an EKS cluster and wants inference to go through Amazon Bedrock in `us-east-1` with the built-in model catalog.

**Account check.** Bedrock turns on model access by default in commercial regions, which leaves one account-level gate: Anthropic's one-time use case form. Nobody in this AWS account has submitted it, so an engineer opens the Amazon Bedrock console, selects an Anthropic model from the Model catalog, and completes the form.

**Policy.** The team allows `bedrock:InvokeModel` and `bedrock:InvokeModelWithResponseStream` on two sets of resources, since both are needed:

- Inference profiles: `arn:aws:bedrock:<region>:<account>:inference-profile/us.anthropic.*`
- Underlying foundation models: `arn:aws:bedrock:*::foundation-model/anthropic.*`

They add `bedrock:CountTokens` on the foundation-model ARNs so that the gateway can count input tokens. Leaving it out would mean the gateway or Claude Code can send a billed model request to get a count.

**Role.** Using IRSA, the team creates an IAM role holding that policy, with a trust policy for the cluster's OIDC provider scoped to the gateway's service account. They annotate the service account like this:

```
eks.amazonaws.com/role-arn: arn:aws:iam::<acct>:role/claude-gateway
```

**Gateway file.** No keys appear in `gateway.yaml`, because the empty `auth` block picks up the role:

```yaml
upstreams:
  - provider: bedrock
    region: us-east-1
    auth: {}
```

Had the team hosted the gateway on ECS or EC2, they would have attached the IAM role to the task definition or instance profile and kept the same `auth: {}`.